**Q: Our Claude Code turns keep dying after long thinking, and we run everything through a Claude apps gateway. I was told to raise some idle timeout. Raise it to what?**

The setting is `CLAUDE_STREAM_IDLE_TIMEOUT_MS`, and you deliver it in a gateway policy. While Claude thinks, the stream carries only pings, and Claude Code eventually ends it. Pick a value that keeps the stream open through your longest thinking pause. If you don't know how long that pause is, start with `1800000`.

For an upstream other than `provider: anthropic`, `1800000` lets a stream stay on pings alone for about 37.5 minutes. When `provider: anthropic` is the model's only upstream, the same value covers about 45 minutes.